A platform engineer at a logistics company manages the encryption keys for her company's cloud systems. Her company has started using Claude Enterprise, and she asks whether the chats and files that staff store in Claude can be encrypted with a key from her own cloud account.

For eligible organizations, they can. Customer-managed encryption keys (CMEK) for Claude Enterprise let an organization encrypt certain new Claude data at rest, such as chats, projects, and files, with a key it holds in its own cloud account. That key replaces a key Anthropic manages. Two limits apply: the organization must be eligible, and the coverage extends to certain new data, not to everything in Claude. To begin, her organization asks its Anthropic account team for access to CMEK.